`claudecode.evals.run_eval` is the Python module that runs the SAST (Static Application Security Testing) Evaluation Tool in anthropics/claude-code-security-review on a single pull request (PR). It is invoked like this:

```bash
python -m claudecode.evals.run_eval example/repo#123 --verbose
```

Here `example/repo#123` is a placeholder for a real PR. The PR specification cannot be omitted: it is a required positional argument, written in the format `owner/repo#pr_number`.